**Q: We actually trust the plugins our engineers install, and we'd like them to be able to override deny rules in Claude Code. How do we switch off that protection?**

The protection comes from the sec-default mod, and an organization lifts it in managed settings, under the plugin's own options:

```json
{
  "pluginConfigs": {
    "cc-plugin-sec-default@builtin": {
      "options": { "allowModsToOverrideDenyRules": true }
    }
  }
}
```

Be aware that the option is broader than its name. It lets the plugins your people install override deny rules and also everything else that sec-default holds along with them. The value must be the literal `true`; nothing else counts.